**Small spenders missing from a Claude Enterprise daily report**

Suppose a Claude Enterprise organization groups a day's cost in a way that produces 250 combinations, yet its report shows just 100. That is the limit of the legacy `usage_report` and `cost_report` endpoints, which keep only the top 100 groups per time bucket. Getting the remaining 150 calls for an API whose rows span every combination with data, which is the beta Usage and Cost Analytics API (`/analytics/usage` and `/analytics/cost`).